**Listening for authentication events in a Zoom Windows app**

To hear about authentication results, logouts and expired identities, a Zoom Meeting SDK app on Windows defines a listener class. In the example from the Zoom plugin (Anthropic's `knowledge-work-plugins` repository), results come through `onAuthenticationReturn(AuthResult ret)`, logouts through `onLogout`, and expiry through `onZoomIdentityExpired` and `onZoomAuthIdentityExpired`. The class also overrides `onLoginReturnWithReason`, which JWT authentication does not use, and it guards `onNotificationServiceStatus` with `#if defined(WIN32)`. All of these come from the base class `IAuthServiceEvent`:

```cpp
class MyAuthListener : public IAuthServiceEvent {
public:
    void onLoginReturnWithReason(LOGINSTATUS ret, IAccountInfo* info, LoginFailReason reason) override {
        // Not used for JWT auth
    }
    // other overrides omitted
};
```